`tool_use_id` on a `web_search_tool_result` block points back to the search call that produced it. With the Claude API's web search tool, that call is the preceding `server_tool_use` block, whose `id` has the same value and whose `input` holds the query:

```json
[
  {
    "type": "server_tool_use",
    "id": "srvtoolu_01WYG3ziw53XMcoyKL4XcZmE",
    "name": "web_search",
    "input": {"query": "claude shannon birth date"}
  },
  {
    "type": "web_search_tool_result",
    "tool_use_id": "srvtoolu_01WYG3ziw53XMcoyKL4XcZmE",
    "content": []
  }
]
```

The empty list here represents a search with no matches. A count of searches is reported separately, as `web_search_requests` under `server_tool_use` in the `usage` object.